**Does it matter when the tracer provider is set up for Anthropic TypeScript SDK spans?**

*My OpenTelemetry setup lives at the bottom of my startup file, after a warm-up request to Claude through `@anthropic-ai/sdk`. I want that warm-up request traced as well. Is the order important?*

Yes. The Anthropic TypeScript SDK needs a registered tracer provider, the OpenTelemetry object that creates spans, and the registration has to happen before the first call you want traced. Move your setup above the warm-up request. With `provider` as the tracer provider you have built, the global registration uses `trace` from `@opentelemetry/api`:

```typescript
import Anthropic from "@anthropic-ai/sdk";
import { trace } from "@opentelemetry/api";

trace.setGlobalTracerProvider(provider); // first

const client = new Anthropic();
await client.messages.create({
  model: "claude-opus-5-6",
  max_tokens: 1024,
  messages: [{ role: "user", content: "Warm-up" }],
});
```